The Agent Sandbox add-on, a GKE Sandbox node pool, and Dataplane V2 or Calico are how Google Kubernetes Engine (GKE) meets the cluster requirements of self-hosted Claude Managed Agents. The add-on supplies the Agent Sandbox controller. The node pool supplies nodes that run gVisor. Dataplane V2 or Calico acts as the network plugin that enforces NetworkPolicy. The cluster also has to be on Kubernetes 1.30 or a later version.